Maren maintains an internal dashboard for a logistics firm. One panel needs to show the details of a single stored credential, and she already has the IDs of both the vault and the credential saved in her database. She wants one call that returns that one record.

The Claude API has a beta endpoint for this, called Retrieve a Credential. A credential here is an item stored in a vault, and the endpoint fetches exactly one of them:

```
GET /v1/vaults/{vault_id}/credentials/{credential_id}
```

Maren substitutes her two saved IDs into the path and sends a GET request. The reply is a `BetaManagedAgentsCredential` object describing the credential. Her panel can display that record, but it cannot display the secret itself, because sensitive fields are never returned in responses.